**Q: Plus AI MCP: new decks only, or edits too? And visuals?**

It handles both new decks and edits. Plus AI MCP is the Claude marketplace plugin for working on PowerPoint presentations with Plus AI from inside Claude, and it can edit existing presentations in two respects: the content on slides and the slide layouts. For visuals, it can generate four kinds of elements: charts, tables, diagrams and icons. A request from its listing that involves an existing deck is "Give me three design-forward versions of slide 3." Editing has the same conditions as creating. You need eligible access on a connected Plus AI account, and the work uses your Plus AI credits.